**"Claude on call: How Claude Tag serves as Anthropic's first responder for CI/CD failures"**

"Claude on call: How Claude Tag serves as Anthropic's first responder for CI/CD failures" is an Anthropic article dated August 18, 2026. Its author is Sachin Malhotra, an engineer on Anthropic's Continuous Integration (CI) team. In it he walks through the on-call agent he built, which powers CI incident response at Anthropic and uses the Claude Tag product in the team's Slack channels.